The Anthropic TypeScript SDK learns which tabs are open, and what has changed in the browser, from a report that the developer's driver for the beta browser toolset supplies. The report has `tabs`, each with `tab_id`, `title`, `url` and `active`, and `state_changes` drained from the developer's own backend. A subclass of `BetaAbstractBrowserToolset20260801` hands this over in its constructor's `super` call, spread together with the other options, as the required option `browserState`.

```ts
// inside the constructor of class MyBrowser extends BetaAbstractBrowserToolset20260801
const tabs = () =>
  backend.tabs().map((t) => ({ tab_id: t.id, title: t.title, url: t.url, active: t.active }));
super({ ...options, browserState: () => ({ tabs: tabs(), state_changes: backend.drainChanges() }) });
```